A Python developer, Kwame, notices that Claude Code has started stopping to ask before it runs `pyright` on his project, which it used to do without a prompt. Some of its process listings now wait for his approval too, and he wonders whether his settings broke.

The new prompts match two changes to Bash permission checks in Claude Code 2.1.290. First, the Bash tool, which runs shell commands for Claude, asks for permission before running `pyright`, because `pyright` is no longer treated as a read-only command. Second, more forms of the `ps` command ask for approval instead of running without asking. Kwame answers the permission prompt when either command comes up, approving it if he wants it to run.